One box remains unchecked on the shutdown list at a florist delivery network. Its order-note agents run on Kubernetes, and the dispatcher and sandbox pods are already gone in every environment.

The last step in stopping an old release of self-hosted Claude Managed Agents is stopping the servers. The commands rely on `$server`, which holds the name of the server's Deployment:

```bash
server=$(kubectl -n cma-server get deployment -l anthropic.com/role=server -o jsonpath='{.items[*].metadata.name}')
kubectl -n cma-server scale deployment/$server --replicas=0
kubectl -n cma-server wait --for=delete pod -l anthropic.com/role=server --timeout=90s
```

The `wait` command gives the server pods up to 90 seconds to be deleted. Servers come last because sandboxes that stop without a running server lose memory store files that they haven't saved. The database backup follows.